**Q: I put my Anthropic key in a `.env` file like I do for every Node project. That should be enough for `ant apply` in the CopilotKit finance assistant quickstart, right?**

It isn't enough, because `ant apply` does not read `.env`. When you provision the copilot-kit-ag-ui quickstart from anthropics/claude-quickstarts, the `ant` CLI needs one of two things: a login made with `ant auth login`, or `ANTHROPIC_API_KEY` exported in your shell. A key that lives only in a `.env` file stays invisible to it.

If you would rather not export the key, log in first and then provision:

```sh
ant auth login
ant apply --yes agents environments
```

The second command creates the demo's cloud environment and its Claude Managed Agent, and records their IDs in `claude-lock.json`.